**Q: Excel formatting under the claude-cookbooks applying-brand-guidelines skill?**

The example skill tells Claude to put headers in row 1, bold, with white text on an Acme Blue background. Acme Blue (#0066CC) is the primary blue of Acme Corporation, the skill's made-up sample brand. Subheaders are bold Acme Navy and data cells are regular Acme Navy. Borders are thin and Neutral Gray, and alternating rows are light gray (#F8F9FA) for readability. In charts, the primary series defaults to Acme Blue, the secondary series to Success Green, and gridlines to Neutral Gray at 0.5pt. Charts get no 3D effects and no gradients.